The community manager at a game studio wants a small app that lets staff add the studio's mascot pictures as chat reactions, see which ones already exist, and retire old ones. Zoom Team Chat calls these custom emojis, and each operation has its own granular OAuth scope, meaning a permission tied to a specific API endpoint. The Zoom plugin in Anthropic's knowledge-work-plugins repository lists them:

| Endpoint | Scope |
|---|---|
| Add a custom emoji | `team_chat:write:custom_emoji` |
| Delete a custom emoji | `team_chat:delete:custom_emoji` |
| List custom emojis | `team_chat:read:list_custom_emojis` |

Every one of the three is also available with `:admin` appended, for instance `team_chat:write:custom_emoji:admin`. The list scope uses the plural `list_custom_emojis`, whereas adding and deleting use the singular `custom_emoji`. Her app performs all three operations, so it needs a scope from each row.